At a drive-through coffee chain, an ordering assistant must answer before the next car pulls up. The developer has a shortlist of models and wants to drop any that can't be sped up on Claude Models on Google Cloud (Anthropic managed), the platform operated by Anthropic.

Fast mode, requested with `speed: "fast"`, varies by model on this platform:

| Model | Fast mode here |
|---|---|
| Claude Opus 5.5 | Yes |
| Claude Fable 5.2, Claude Mythos 5.2 | Yes, in Messages API requests |
| Claude Opus 5 | No; only on the Claude API (Messages and Managed Agents) |
| Claude Opus 4.6 | `speed: "fast"` returns a 400 |
| Any other model | Unconfirmed |

Claude Opus 5 and Claude Opus 4.6 come off the shortlist. A candidate from the last row needs a test first, unless the fast mode documentation page confirms it for this platform.